**`modifiers` on the five click members**

`modifiers` is an optional input naming a key chord that stays held while a click happens, for example `"shift"` or `"ctrl+shift"`. In the Claude API's browser use tool (`browser_toolset_20260801`), all five click members accept it: `left_click`, `right_click`, `middle_click`, `double_click` and `triple_click`. Each aims at a coordinate or a referenced element through its `target`. The last two use the left mouse button, and a `triple_click` typically selects a line or paragraph. Your application performs the click in its own browser.